**Switch to group-based configurations**

**Switch to group-based configurations** is the control, in the banner at the top of the Claude Code Managed settings page on claude.ai, that puts group configurations into effect. Until it is clicked and confirmed, members continue to receive the organization-wide configuration, which leaves room to build and test everything. Afterward, members get their configurations within about an hour, except for keys that apply only at the next launch. Group configurations in server-managed settings need an Enterprise plan and aren't available yet with HIPAA enabled.